**Q: I'm new to administering Claude Enterprise. Can I see how many people reach a connector through the login our company set up, versus signing in themselves?**

Yes. Rows from the Claude API's beta Get Connector Usage endpoint (`GET /v1/organizations/analytics/connectors`, API key with the `read:analytics` scope) include two fields for this. `managed_auth_distinct_user_count` counts distinct users whose connector use ran on Enterprise Managed Auth, an organization-managed credential provisioned through your identity provider. It is read from the token record each request used. Its companion, `individual_auth_distinct_user_count`, counts distinct users whose use ran on their own individual credential, connected through their own consent flow. Both can be null, for example when managed-auth reporting is not enabled for your organization or for days before 2026-07-01.